A developer building an onboarding assistant for a payments company has one API guide that covers three topics. She has been sending it to Claude as three separate documents with the same title, which clutters her reference list.

In the Claude Messages API, a single `search_result` content block, which carries your own content with a source and title that Claude can cite, accepts several text blocks in its `content` array. Each has the form `{"type": "text", "text": "..."}`, so the three topics stay distinct under one `source` and `title`:

```json
{
  "type": "search_result",
  "source": "https://docs.company.com/api-guide",
  "title": "API Documentation",
  "content": [
    {"type": "text", "text": "Authentication: All API requests require an API key."},
    {"type": "text", "text": "Rate Limits: The API allows 1000 requests per hour per key."},
    {"type": "text", "text": "Error Handling: The API returns standard HTTP status codes."}
  ],
  "citations": { "enabled": true }
}
```

She can send the block directly in a user message or return it from a tool.